**Does `run_tools_eagerly` skip the safety checks?**

`run_tools_eagerly` (TypeScript: `runToolsEagerly`) is the tool runner flag that, with `stream`, lets a browser or computer call begin while Claude's response streams. It doesn't bypass the checks you configured on the beta toolsets in the Python and TypeScript SDKs. Your URL policy, your file policy and `confirm`, the approval callback, are all still called before a call runs. What shifts is timing: the SDK can invoke `confirm` before the response has finished streaming.